**Why an MCP skill's name can be longer than server plus skill**

Where a server comes from affects what its skills are called in Claude Code (v2.1.331 or newer, and v2.1.347 for claude.ai connectors). A server you added as `docs` gives its `pdf` skill the short name `docs:pdf`, but connectors and plugin servers put a prefix in front. The server portion is also normalized: hyphens are kept, while spaces and any other punctuation turn into underscores. So a `docs` server from `my-plugin` yields `plugin_my-plugin_docs:pdf`, and a connector named Docs yields `claude_ai_Docs:pdf` in the terminal.